**Blank version header versus no version header**

*A colleague claims that sending an empty `anthropic-version` to the Claude Compliance API is the same as leaving it off. True?*

They are different cases. An empty value, or one that is not an available version, gets a 400 `invalid_request_error` from every endpoint, and the message repeats what you sent:

```text
anthropic-version: "2026-10" is not a valid version
```

Omitting the header produces the following 400 `invalid_request_error` on only some endpoints, such as the Security posture endpoint:

```text
anthropic-version: header is required
```

Neither approach is the one to use. Set `anthropic-version` on every Compliance API request, with a value taken from the published list of API versions.